Java code that reads Claude's events turn by turn in an automated tool loop has a cleanup duty: close each turn's stream when finished with it. A try-with-resources block inside the `for` loop does this while `stream.stream().forEach(...)` visits the events. The objects being closed are `StreamResponse<BetaRawMessageStreamEvent>` instances, which the Claude Java SDK's beta tool runner, `BetaToolRunner`, supplies through its `streaming()` method.

```java
for (StreamResponse<BetaRawMessageStreamEvent> stream : runner.streaming()) {
    try (stream) {
        stream.stream().forEach(event -> IO.println("event: " + event));
    }
}
```